**Conversations saved under the Claude for M365 per-installation identifier**

The per-installation identifier is what Claude for M365 uses as the chat history identity when there is no Claude account and Office has not supplied a Microsoft Entra ID sign-in since local storage was created. Conversations saved under it belong to the installation, not to the user's directory account. As soon as Office supplies the Entra ID sign-in, the add-in stops listing those conversations. They stay on the device's disk, and the add-in does not transfer them to the Entra ID sign-in.